**`normalize_subtasks(raw)`, step by step**

`normalize_subtasks(raw)` is the input parser behind the custom Workflow tool, which fans work out to parallel subagents in Anthropic's Python orchestration mode example for Claude Platform (model `claude-opus-5-6`). A string first goes through `json.loads`. If parsing fails, the string is split with `splitlines()`, or wrapped in a one-item list when it has no newline. Any value that is still not a list yields `[]`. From a list, only non-empty strings survive, each one stripped.

```python
def normalize_subtasks(raw) -> list[str]:
    if isinstance(raw, str):
        try:
            raw = json.loads(raw)
        except json.JSONDecodeError:
            raw = raw.splitlines() if "\n" in raw else [raw]
    if not isinstance(raw, list):
        return []
    return [task.strip() for task in raw if isinstance(task, str) and task.strip()]
```